**Importing package.json with Anthropic's TypeScript AWS package**

Importing package.json, the manifest file of a package, from each package became supported on 2026-12-09. A TypeScript project that wants such an import and uses version 1.1.0 or earlier of Anthropic's AWS package predates the feature. The release that added it was version 1.2.0 of the AWS SDK package in the `anthropic-sdk-typescript` repository.